**The tool that accompanies the skill list**

A skill list never travels alone in "Claude Skills for financial applications", the Claude Cookbook notebook dated October 15, 2025. Whichever of Claude's Excel, PowerPoint or PDF skills is chosen, the notebook's Python helper passes one tool next to the `container` argument of the beta call `client.beta.messages.create`:

```python
container={"skills": skills},
tools=[{"type": "code_execution_20250825", "name": "code_execution"}],
```

That single entry in `tools` is the code execution tool, named `code_execution`, with type `code_execution_20250825`.